**Who contacts whom: network direction in self-hosted Managed Agents workers**

In Claude Managed Agents, a self-hosted worker is a process that you deploy to claim work items from a queue so that the sessions' tool calls run in your own sandboxes. The feature is in beta on the Claude API and on Claude Platform on AWS, under the beta header `managed-agents-2026-04-01`. It supports models such as `claude-opus-5-6`, `claude-sonnet-5-6`, `claude-haiku-5-5`, `claude-fable-5-2` and `claude-mythos-5-2`, along with others including `claude-opus-4-8` and `claude-sonnet-4-6`.

Every deployment answers two questions. One is where a session runs: inside the worker's process, or in a sandbox of its own. The other, the subject here, is how the worker claims work, and the two answers differ in the direction of network traffic.

An *always-on* worker is a long-running process that polls the queue without pause. All of its traffic consists of outbound HTTPS requests, so nothing on your side has to be exposed to Anthropic. This mode is available in the `ant` CLI worker and in the SDK workers for Python, TypeScript and Go.

A *webhook-triggered* worker reverses the first step. A handler waits for the `session.status_run_started` event and begins polling when it arrives. No poller sits idle between sessions, but you must provide a webhook endpoint that Anthropic can reach. The three SDK workers support this mode, and the `ant` CLI worker does not.

Because the CLI and SDK workers cover different combinations of the two decisions, check the claiming mode against your tooling early. A team that cannot accept inbound requests can use either kind of worker in always-on mode. A team that wants no idle process needs an SDK worker, or its own implementation, plus a reachable endpoint.